**I've got a rough description of my living room and what I want in it. Is there a Claude plugin that can lay out the furniture for me?**

Yes, the Claude marketplace lists a plugin called Interior Design AI that is aimed at this job. Its listing calls it a "room plan studio." You supply a room brief, meaning your description of the room, and the plugin's stated output is a finished furniture plan viewed from above, paired with a style palette. The result is saved in your MegaScenes library. MegaScenes is the service at megascenes.com that the Interior Design AI plugin connects to.